The CI runners that Ingrid maintains can't clone repositories once a job starts, but the jobs need her company's Claude Code plugins. Several designers on staff have a related problem: they have no account on the git host, so they can't fetch the private plugin catalog.

A plugin seed covers both groups. A seed is a plugins directory that is filled in advance, at build time. Ingrid sets the environment variable `CLAUDE_CODE_PLUGIN_SEED_DIR` to its path. At startup, Claude Code registers the marketplaces (plugin catalogs) stored in the seed and loads the plugin caches from the seed in place, with no cloning.

That makes seeds the fit for container images, for CI runners that can't clone at runtime, and for users without git-host accounts. Seed plugins still have to be turned on through `enabledPlugins`.